An auction house's cataloguing app calls the Claude API under legacy zero data retention (Legacy ZDR). To save engineering time, its developer proposes retiring the app and letting cataloguers work in the company's Claude chat workspace and in a spreadsheet add-in instead.

That swap would change how the data is handled. The Claude Teams and Claude Enterprise product interfaces are not ZDR-eligible, and Claude for Excel is not currently ZDR-eligible either. There is a single exception among the Teams and Enterprise interfaces: Claude Code on Claude Enterprise has its own ZDR offering, separate from Legacy ZDR, limited to qualified accounts and enabled separately by Anthropic. That exception does not help cataloguers who use chat or spreadsheets. Work that should remain under Legacy ZDR stays in the app, using eligible features of the Claude Messages and Token Counting APIs.